A market research firm asks its agent for a summary of this week's competitor announcements, and the agent has no way to look anything up online. A developer starts sketching a home-made scraper to feed it pages.

A self-hosted Claude Managed Agents server has two web tools, `web_search` and `web_fetch`. Whether agents can use them depends on `web_tools.enabled` (`CMA_WEB_TOOLS__ENABLED`), which defaults to `false`.

```yaml
web_tools:
  enabled: true
```

The default has a condition that can surprise an operator. As soon as any other `web_tools` setting is set, it becomes `true`. Adding only `web_tools.blocked_domains` or `web_tools.max_content_tokens`, for instance, turns the tools on without `enabled` appearing in the file. An operator who wants to prepare a domain list while the tools stay off should therefore write `enabled: false` explicitly. Changes to the settings file call for a restart of the servers.